**Reader's letter: "My approval queue went quiet" (Claude Managed Agents)**

*"My agent's tools use the `auto` permission policy. I assumed that whenever the server is unsure about a call, it lands in my approval queue. Yesterday the queue stayed empty while calls were refused. Is my queue broken?"*

Possibly not, because the assumption covers only one of two cases. Your queue is fed by tool-use events whose `evaluated_permission` is `"ask"`, meaning that the call is paused until you approve or reject it. Two things produce that value: the `always_ask` policy, shown as `evaluation: {"type": "always_ask"}`, and an `auto` evaluation that came to no determination and held the call:

```json
{ "type": "auto", "evaluated_permission": { "type": "ask", "reason_code": "indeterminate" } }
```

An undecided call is not always held, however. The server can also refuse it:

```json
{ "type": "auto", "evaluated_permission": { "type": "deny", "reason_code": "indeterminate" } }
```

This happens, for example, when the organization has no credits left or has hit a spend limit, so check both if yesterday's events look like the second snippet.

Open the refused events before concluding anything, since `"deny"` has two further explanations. A `reason_code` of `"high_risk"` under `auto` means that the server did reach a verdict and rejected the call as high-risk. An event with no `evaluation` object at all means that the agent asked for a tool that is not enabled in the session.

When you explain the refusals to the people using your product, do not paste in `indeterminate` or `high_risk`. Those codes are for your code to branch on and for your audit trail. Choose a sentence of your own for each case.